**Tool Reference: The LogMeIn Resolve Connector for Claude, by Area of Work**

The LogMeIn Resolve connector gives Claude access to a user's environment in Resolve, an endpoint management and remote monitoring platform. Its marketplace listing names individual tools, and they can be grouped next to the uses the listing describes.

| Area | Use described in the listing | Tools include |
|---|---|---|
| Alerts | Review what is firing, find the pattern, acknowledge in bulk | `acknowledge_alerts` |
| Helpdesk | Read the ticket queue, draft updates, open tickets with service and priority already set correctly | `create_helpdesk_ticket`, `add_helpdesk_ticket_comment`, `get_helpdesk_ticket`, `get_helpdesk_ticket_history`, `get_helpdesk_services` |
| Knowledge Base | Turn a resolved issue into an article while the detail is fresh | `create_kb_document`, `create_kb_draft`, `create_kb_folder`, `delete_kb_document`, `delete_kb_draft`, `delete_kb_folder` |
| Remote support | Set up a session and send the invitation from within the conversation | `close_remote_support_session` |

A further group concerns assets, software and devices. For assets, the listing names `create_asset`, `get_asset` and `delete_asset`, along with five more creation tools: `create_asset_common_model`, `create_asset_label`, `create_asset_location`, `create_asset_location_details` and `create_asset_manufacturer`. Software has `create_software` and `delete_software`, and devices have `get_device`.

The names follow a pattern in which a verb comes first and the object follows. The Knowledge Base tools pair a create and a delete tool for each of three objects: documents, drafts and folders. Among the helpdesk tools, three begin with `get_`, one creates a ticket, and one adds a comment to a ticket.